`usage.fallback_credit` is the object in which Claude Platform reports the outcome of a fallback credit redemption. The flow behind it has two requests. The first is refused and can return a credit token. The second goes to a fallback model and presents that token. Fallback credit redemption is in beta, and its beta header is `fallback-credit-2026-07-01`. A refusal does not always include a token, so the retry step depends on one being present.